**We reach Claude through a cloud provider. Is there a separate Rust crate for that, and where do I see how to set it up?**

You use the same `anthropic` crate. In the Claude API Rust SDK, every supported cloud platform has a Cargo feature that you enable and its own client under `anthropic::platforms`. Amazon Bedrock, for instance, is enabled like this:

```bash
cargo add anthropic --features bedrock
```

For setup, read the crate's `src/platforms/<module>/mod.rs`, replacing `<module>` with the platform module's name, such as `bedrock_mantle`. Once the crate is installed, its source is under `~/.cargo/registry/src/`. The list of supported platforms is at `https://platform.claude.com/docs/en/cli-sdks-libraries/sdks/rust.md`. The Rust SDK is in beta, so a minor release can change its interface.